**Q: I'm new to this move. If I import from the third-party Claude app into Claude Desktop, do my scheduled tasks lose their files, and do my instructions come along?**

Claude Desktop v2.42304.0 (2026-10-15) improved the import from Claude (third-party) so that copied scheduled tasks keep their files and folders.

Two further improvements depend on how your organization is set up. They apply only where device management turned the import on and no HIPAA restriction applies. In that case, Settings > Import offers your instructions for Claude and Cowork, and tasks keep their tool approvals for local MCP servers that are unchanged. The carried-over approvals cover unchanged servers only.